**Briefing: Matching Tokens to Endpoints in Zoom Team Chat**

The Zoom Plugin's Team Chat API Selection Guide names one cause for most Zoom Team Chat implementation issues: authentication of one integration type used with endpoints of the other. A user-type integration combines the Team Chat API, User OAuth and `/v2/chat/users/...` paths. A bot-type integration combines the Chatbot API, Client Credentials and `/v2/im/chat/messages`. How a token was obtained shows which endpoint it belongs with.

**User token.** It comes from the authorization_code flow, which requires the user to log in and consent, and its scope is limited to that user's data. The app redirects the user to this address:

```
https://zoom.us/oauth/authorize?response_type=code&client_id=${CLIENT_ID}&redirect_uri=${REDIRECT_URI}
```

It then exchanges the returned auth code for an access token and presents that token as `Authorization: Bearer` to `https://api.zoom.us/v2/chat/users/me/messages`.

**Bot token.** It comes from the client_credentials flow, involves no user login, and is limited to bot actions. The app sends a POST to `https://zoom.us/oauth/token` with the body `grant_type=client_credentials` and an `Authorization: Basic` header holding `CLIENT_ID:CLIENT_SECRET` in base64. The `access_token` in the response is used as a Bearer token on `https://api.zoom.us/v2/im/chat/messages`.

Both final calls carry an `Authorization: Bearer` header, so the header's form does not reveal a mismatch. When an integration fails, the check is whether a token obtained after a consent page is going to `/v2/chat/users/...` and a token obtained with `grant_type=client_credentials` is going to `/v2/im/chat/messages`.